**I've been setting `ending_at` to the current time when I divide Claude's analytics cost by usage, to get the freshest rates. Anything wrong with that?**

Two things. When you derive per-token rates from the Usage and Cost Analytics API, both ends of the range, `starting_at` and `ending_at`, should fall on UTC midnights. Also, `ending_at` should be at or before the earlier of the `data_refreshed_at` values that `GET /v1/organizations/analytics/cost` and `GET /v1/organizations/analytics/usage` have returned. Suppose `/cost` reports a refresh at 14:00 UTC on the 10th and `/usage` one at 03:00 UTC on the 11th. The earlier value is on the 10th, so the latest usable `ending_at` is the midnight that starts the 10th. Use the identical range for both reads.